**Comparison: Crow and Falcon, FutureHouse's Literature Agents**

Crow and Falcon both work with scientific literature on FutureHouse's Claude-powered platform, but they serve different requests and return different products.

| | Crow | Falcon |
|---|---|---|
| Role | General-purpose agent for literature search and precise answers | Agent for deeper analysis and report generation |
| Inputs | Scientific sources that it gathers | Several specialized scientific databases, such as OpenTargets |
| Output | Scholarly, cited responses | Structured reports with abstracts and conclusions |
| Suited to | Specific scientific questions | Thorough literature reviews and high-level synthesis |

Crow follows a systematic workflow that runs from gathering information to delivering a final answer, and it uses Claude to evaluate the evidence along the way. A scientist who can state one well-defined question receives a cited reply to that question.

Falcon produces comprehensive documents instead. Anthropic's case study of FutureHouse describes its complete reports as particularly valuable for researchers who are exploring new domains.

Handling literature well involves more than the text of each paper, and FutureHouse credited Claude's contextual understanding with improving research quality. Skarlinski of FutureHouse said that "Claude 3.7 is an excellent model for orchestration," pointing to the way it worked through complex scientific literature while remaining aware of metadata, including citation counts and journal quality. Compared to other approaches, Skarlinski said, this contextual reasoning "significantly improves our final outputs."